**`CLIENT_ASSERTION_FILE` is read per request**

`CLIENT_ASSERTION_FILE` names the file holding the client assertion, the JWT for `auth.claude.com` requests in Linked billing (beta on the Claude API). The JWT rotates, so code reads the file again for every request. In plain Python:

```python
import os

def read_client_assertion():
    # Call this for each request.
    with open(os.environ["CLIENT_ASSERTION_FILE"]) as f:
        return f.read().strip()
```

The federation JWT, which SDK and CLI code uses through `ANTHROPIC_IDENTITY_TOKEN_FILE`, usually needs a different audience and belongs in a separate file.